SDK 1.x and SDK 2.x of `anthropic`, the Python client library for the Claude API, are each tied to a dated API version. Release line 1.x sends `2023-06-01`. Release line 2.x sends `2026-10-21`. Because the pairing follows the package's major version, the number before the first dot in an installed `anthropic` release tells a developer which of these two API versions the project's requests carry.